`client.beta` is the namespace that holds Claude Managed Agents resources in the Anthropic Python SDK. Under it are `client.beta.environments`, `client.beta.agents` and `client.beta.sessions`, each with a `create` method. The client comes from the `anthropic` package, which is installed with pip and then imported.

```bash
pip install anthropic
```

```python
import anthropic

client = anthropic.Anthropic()
```